The drug/biologics resource table in the clinical-trial-protocol skill, published in Anthropic's anthropics/healthcare repository, pairs parts of Title 21 of the Code of Federal Regulations (CFR) with their subjects. It lists 21 CFR 312 for IND (Investigational New Drug) requirements and regulations, 21 CFR 314 for NDA (New Drug Application) regulations, and 21 CFR 601 for BLA (Biologics License Application) regulations. For manufacturing requirements it gives 21 CFR 210-211, labeled cGMP.